Launching scripts and Remote Execution jobs across many managed devices, then checking how they stand with no separate console opened, is one use that IT teams have for Claude when it is linked to their Resolve environment. This capability is stated in the Claude marketplace listing for the LogMeIn Resolve connector, which acts on behalf of the signed-in technician.